Shared request-building code can break when it is pointed at a new model. Imagine a helper that attaches the same default settings to every Claude API call, and that starts receiving 400 errors once its model is changed to Claude Sonnet 5.5. The defaults deserve a check for three parameter names that this model does not accept: `temperature`, `top_p`, and `top_k`. Removing them from calls to Claude Sonnet 5.5 eliminates that cause of the error.